Reserving a hackathon's whole final day for the demo video is the change one winner of the Built with Opus 4.7 Claude Code hackathon said he would make. "Many people in the hackathon Discord warned about this, and they were right. Next time, I'd reserve that entire last day just for producing the demo," he said, after finding that a 3-minute video took far longer than expected and running close to the deadline while making it with Claude and Hyperframes. The advice came from Rene Hangstrup Møller, builder of Virtual Puppet Theater.